**Can I read the grader's chain of thought while it scores my Claude Managed Agents outcome? It would help me debug a rubric.**

No. The grader, which scores each iteration against your rubric in its own independent context window, keeps its reasoning opaque. While it runs, a Managed Agents (beta) session emits `span.outcome_evaluation_ongoing` events. These are heartbeats that carry the `outcome_id`, and they tell you that grading is underway without revealing what the grader is thinking.

They suit a "grading in progress" indicator. For rubric debugging, wait for the round's `span.outcome_evaluation_end` event and read its `result` and its text `explanation`, which is where the verdict and the stated reasons for it show up.